**A colleague mentioned that Productised for Claude has some kind of "brain" tools. Is that a real thing, and what are they called?**

Your colleague is right. The Productised plugin's listing in the Claude marketplace includes four tools with "brain" in their names: `add_brain_memory`, `add_brain_source`, `brain_ask` and `delete_brain_item`. Two of them begin with "add", one ends in "ask", and one begins with "delete". The same tool list also includes `add_mcp_connection`. Productised, whose tagline is "AI-Powered Inbound for Claude", lists these tools by name only, so the listing does not explain what the brain holds or how an MCP connection is configured.